Truncation is the clipping of a case by a token or context limit, and in an eval built on the Claude API it is easy to misread as the model choosing to stop. The safeguard is a comparison made against the eval's configuration. Take the longest prompt in the case set and the longest plausible correct answer, and check them against the configured context window and `max_tokens`. If a response is cut off anyway, it has to surface as `status: truncated`, never as a wrong answer.